**Questions and answers on managing Zoom team chat channels with classic scopes**

These answers follow the reference of Zoom classic OAuth scopes in the Zoom plugin of Anthropic's knowledge-work-plugins repository, where each scope, a permission that an app requests, is paired with its associated APIs.

**What can an app manage with `chat_channel:write`?**
Described as "View and manage current user's team chat channels", it spans the life of a channel: create, update, join, leave, delete and batch delete. For membership, it covers inviting members, removing them singly or in batches, promoting members to administrators and batch demoting administrators. For mention groups, it covers creating, updating and deleting them and adding or removing their members.

**What does `chat_channel:write:admin` add?**
This scope, "View and manage all users' team chat channels", lists the same management APIs plus seven more. Three concern groups: Invite channel members (Groups), List channel members (Groups) and Remove a member (group). The others are List account's public channels, List the members of a mention group, Get retention policy of a channel and Update retention policy of a channel.

**Which scope changes a channel's retention policy?**
Within the `chat_channel` family, only `chat_channel:write:admin` lists Update retention policy of a channel. Reading the policy with Get retention policy of a channel is listed under two scopes, both of them admin scopes: `chat_channel:read:admin` and `chat_channel:write:admin`.

**Does `chat_channel:write` list the API that shows a mention group's members?**
It does not, although it can add and remove them. List the members of a mention group appears under `chat_channel:read`, `chat_channel:write:admin` and `chat_channel:read:member` ("View team chat channels as a member"), which has no other associated API.